Suppose an old script answers every run with a 404, and its owner hopes that installing `anthropic` 1.x, the newer major version of the Python SDK, will fix it. If the script dates from the Text Completions era, the `model` argument is the place to look. Retirement applies to the model, so SDK 0.x and SDK 1.x receive the same 404 for it. The retired names typically found in such code match `claude-instant-*` or `claude-2.x`, and the request works again only once it names a Claude model that is still served.